Structured outputs on the Claude API restrict the response text to JSON matching a schema, which leaves thinking as the only place where Claude Sonnet 5.5 can work a problem out. This matters for tasks with a few steps, such as applying a rule, ranking items or totaling figures. Asked for JSON on those tasks, the model frequently answers without thinking first, especially at `low` and `medium` effort, and skipping thinking can reduce its accuracy.